How should a test script call a crossword-clue generator built on Claude? Its developer wants to run eighty sample words through it, several times each, and is unsure whether to mock parts of the app first. The generator takes a word, calls Claude and returns a clue, without saving or sending anything.

In the claude-api skill's eval workflow, one rule settles the choice: the runner uses whichever option is closest to production while still being safe to run N times in a row. The options are calling the real entry point directly, hitting the production endpoint with test or mock user IDs, or calling a thin wrapper that mocks production side effects. Because repeating the clue generator harms nothing, the runner can call the real entry point directly. That keeps the app's own retries, tools and context assembly in every run.